A token issued for the wrong account or app, an OAuth app type that does not fit the use case, scopes that were never granted or never activated, and misuse of `me` under the User OAuth versus Server-to-Server OAuth rules can each break a Zoom REST API call. According to the rest-api skill of the partner-built Zoom plugin for Claude, these four are the common causes behind two error messages: "Invalid access token" and "does not contain scopes".